**`idp_hint` checks for Claude's connector dialog box**

`idp_hint` is the authorization URL parameter to examine when both options in Claude's beta connector sign-up dialog box behave alike, but only after one simpler check. Work in this order:

1. Log out of your product and retry, because your server might skip to its permission screen for a logged-in browser.
2. See whether your authorization URL has its own `idp_hint` value. If so, Claude doesn't add `idp_hint=claude`, and you should tell Anthropic support.
3. Check the server code that handles `idp_hint`, which might not read the parameter.